Closing a gap between an AI regulation and company practice can take six kinds of work. It may need only a policy update, or it may call for a process change, a product or system change, a new assessment, renegotiation with a vendor, or a registration or filing. These are the options Claude is told to choose among for the "Effort to close" line when following `reg-gap-analysis`, the regulation-diffing skill in the AI Governance plugin of claude-for-legal, Anthropic's GitHub repository.